An IT administrator at a print shop sets up a file-handling Model Context Protocol (MCP) server for Claude on the front-desk computer. Staff drop the day's jobs on the Desktop, and he wants the server to work there and leave the rest of the machine alone.

MCP roots draw that boundary. A root is a file or folder on the local machine that an MCP server is granted access to. When only the Desktop folder is granted, the server is not to access files in other locations such as Documents or Downloads.

The boundary depends on the server's code. The MCP SDK does not enforce root restrictions automatically, so the limit holds only if the developer implemented the check. The administrator should confirm that each tool that touches files tests the requested path against the approved roots before it acts.